Consider a support assistant on the Claude API that pastes a product manual into each request and forwards uploaded screenshots and PDFs without reducing them. Someone estimating its cost from the code should record both patterns. Inlined documentation falls under the reference material check, while full-size images, PDFs and large files fall under the media check of the cost profile.